The ai-inventory skill in Anthropic's ai-governance-legal plugin (claude-for-legal repository) records EU AI Act roles and tiers but does not look obligations up in a table. After any write, it has Claude say: "Recorded. When you're ready to walk through obligations for this system, just ask — I'll do it in-conversation and flag where the AI Act article mapping needs your verification. I don't derive obligations from a table because the mapping is complex and changing."